A moving company's client reserves the same truck again after every restart. Its table of requests keeps the first status it learns, so an approved reservation stays "allow" even though a result was posted long ago.

The TypeScript reference custom tool loop for Claude Managed Agents keeps a `states` map from call ID to status, and a result event always overwrites whatever was there with `"closed"`. A closed call gets no further step. Each result type names its call through a different field:

```typescript
case "user.custom_tool_result":
  states.set(event.custom_tool_use_id, "closed");
  break;
case "agent.tool_result":
  states.set(event.tool_use_id, "closed");
  break;
case "agent.mcp_tool_result":
  states.set(event.mcp_tool_use_id, "closed");
  break;
```

The first case covers tools that the app runs itself, such as the truck reservation. The second covers built-in tools and the third covers MCP tools. None of these writes checks for an earlier state first.